An engineering manager at a game studio froze app versions for a release crunch. The crunch is over, but several artists' copies of Claude Desktop still won't update, even after they restarted during a server outage.

The freeze came from the studio's bootstrap server, the HTTPS endpoint that returns each user's configuration:

```json
{ "disableAutoUpdates": true }
```

On Claude Desktop 7.37095.0 or later, the device keeps this value between launches, and the block has no time limit. It lifts only when the app gets a usable response from the server at a launch, and that response omits the key or sets it to `false`. The block then ends at that launch or the next one.

A `401`, a `5xx`, or a response to a request with nobody signed in leaves updates blocked. Signing out does end the block. The manager removes the key and has the artists relaunch once the server is healthy.